The attach request of the Claude Tag API links a Bundle to a Slack channel or workspace at most once. Sent again for the same pairing, it returns `200` along with the existing Bundle target, the record of that attachment. The detach request handles repetition differently: a second detach of the same attachment returns `404`. Both requests are in beta and available only to Claude Enterprise organizations.